A public body, such as a government agency, gives different details in Anthropic's Verification Portal when applying from a vendor's link for zero data retention or Enterprise Frontier Safeguards (beta) on Claude requests. It adds a government web page that names it, and it can skip the finance figure, the majority owner, and the registration details. Registration details are still required from a separate legal entity and from a government-owned or controlled lab, enterprise, or fund.